Priya administers Claude for a game studio where six Slack channels all work on the same three GitHub repositories. She has been picking those repositories again for each channel and wants one list to maintain. Claude Tag's bundles fit this job. An admin can grant GitHub repositories through a bundle, and the bundle's places (all of Slack, a workspace, or a channel) decide which channels can use the repositories in it.

To start, Priya goes to **Organization settings > Claude Tag** at claude.ai/admin-settings/claude-tag. Under **Claude's access**, she selects the **Bundles** tab. From there she opens an existing bundle, or clicks **Add** to create one. Granting repositories this way requires the **Owner** role or the **Claude Tag Admin** permission in the Claude organization.